**Troubleshooting: A Claude Code Session Is Missing From the Compliance API**

*Symptom:* A user ran Claude Code, and the Compliance API's session endpoints show no transcript, or show less than expected. Work through these causes.

**How did the session authenticate?** Local session endpoints return sessions that users run while signed in with a Claude Enterprise account. A Claude Code session authenticated with a Claude Console Developer API key is not captured.

**Which platform served it?** Sessions run through a third-party cloud platform, meaning Amazon Bedrock, Google Cloud, or Microsoft Foundry, are not captured.

**Where did it run?** Claude Code cloud sessions execute on cloud infrastructure instead of the user's machine. They, including Claude Code cloud scheduled tasks (formerly routines), are not captured unless the cloud session belongs to a project in the new projects experience, where coverage is in beta.

**Does a retention setting apply?** Sessions under zero data retention are excluded. An organization with HIPAA readiness enabled gets local session data only for Cowork and Claude Code, and that data is stored for 30 days, so check the session's age.

**Is the session listed while its messages fail with 503?** Organizations on customer-managed encryption keys normally receive local transcripts like anyone else. During a period when the key cannot be used, the messages endpoint answers 503 Service Unavailable in place of the transcript, though the session's metadata remains in the listing.

**Is the transcript present but lacking some on-device step?** A local session is recorded only as its requests arrive at the Claude API. Anything that happened on the machine and was never sent to the API does not appear.